A ticket-routing tool for a bike-share help desk sorts thousands of short messages a day. On Claude Haiku 4.5 the team kept it cheap by running most calls with no thinking and giving the rest a tiny thinking budget. They want the same frugality on Claude Haiku 5.5.

The control for this on Claude Haiku 5.5 is effort, set through `output_config.effort` in the Messages API request. Effort decides how much thinking, or reasoning ahead of the answer, the model does. It sits beside adaptive thinking:

```json
{
  "thinking": { "type": "adaptive" },
  "output_config": { "effort": "medium" }
}
```

For workloads that ran on Claude Haiku 4.5 without thinking, or on a small budget to save tokens, the team should choose a lower effort level. At a lower level, Claude Haiku 5.5 thinks less, and on simpler requests it can skip thinking entirely. The `thinking` field may be omitted, since adaptive thinking is the default.